`Host`, as seen by an MCP server behind a Claude Enterprise MCP tunnel, carries the host and port of the route's internal URL, such as `docs-mcp.example.corp:8080`. A server whose allowed hosts don't include that value refuses the header and returns status 421. The tunnel's proxy passes the response back unchanged and logs `request completed` with that status. Add the internal host and port to the server's allowed hosts to fix it.